A developer on a knitting-pattern assistant is defining typed models for the data that describes her Amazon S3 buckets. She needs to know which properties exist in which state so that validation doesn't reject good responses.

The data is the Admin API `status` object for Enterprise Frontier Safeguards (EFS) customer-owned storage, a beta feature. Its extra fields follow `status.type`:

| Field | Present for | Meaning |
| --- | --- | --- |
| `healthy` | `available`, `active`, `draining` | Whether the latest check passed |
| `last_checked_at` | `available`, `active`, `draining` | When that check ran |
| `removal_started` | `draining` | `true` once a delete has begun |

The fourth type, `pending_configuration`, isn't in any of those rows, so her model shouldn't require these fields for it. Code that consumes `healthy` also needs care: a daily check that reaches no result leaves `healthy` and `last_checked_at` untouched, even if the bucket has stopped working.